**Deploying Claude's Office add-ins with no credential in the manifest**

An admin who deploys Claude for Excel, PowerPoint, Word, or Outlook through a third-party platform should keep every credential out of the add-in manifest and out of URLs. Two options achieve this, and both are preferred over URL configuration. One is to have a service hand out values such as the gateway token; this is the bootstrap endpoint, set with `bootstrap_url`. The other is Microsoft Entra ID sign-in, where the user's Entra token serves as the gateway credential; it is turned on with `gateway_auth_source=entra`.